Retrying a refresh that the OAuth server rejected with a 4xx is the wrong response, and sending a user through authorization again over a brief outage is unnecessary. Claude Managed Agents (beta) helps tell these cases apart for OAuth credentials stored in a vault (type `mcp_oauth`). A lost grant or a 4xx rejection is reported as `invalid`: prompt the end user to re-authorize. A 5xx, a 429 or a network failure is reported as `unknown`: wait, then try again. A working token is reported as `valid` and needs nothing. These values arrive in the top-level `status` field returned by `mcp_oauth_validate`.